The `response_inclusion` parameter drops consumed result blocks from the API response, and it was designed for agentic workflows. It came to the Claude API on June 11, 2026 with a new version of each of two tools:

```
web_search_20260318
web_fetch_20260318
```

The first is the web search tool's version and the second is the web fetch tool's. Neither required a beta header.